**Confirming the ERP and looking up a transaction hash in TRES**

Before an invoice or bill can be closed against a blockchain transaction, Claude needs to confirm that an ERP (the accounting system holding those invoices and bills) is connected, and it may need to load the transaction from a hash. In the `tres-invoice-bill-matching` skill of the TRES Finance plugin, the connection check happens once per session and uses the TRES `integration` query with the filter `isErp=true`. Looking up a transaction from its hash is done with a different query, `transaction(identifier:)`.